What began as a quick intake form has become something Rosa's whole facilities department relies on. She is a developer, and her manager now wants the form to run on the department's own systems. The form is a custom artifact, an interactive page Claude built from her description.

Her first thought is to export it as HTML, but the exported copy loses the parts that save entries, use Claude, or use connected tools. For an intake form, saving entries is the point.

To turn a custom Claude artifact into software she runs herself, Rosa takes two steps. First she asks Claude for the artifact's code, for example "Give me the code for this intake form." Then she builds the full version in Claude Code, using that code as her starting point.